**Reading a screen share's status and canvas on Windows**

Handling a screen share in the Zoom Video SDK for Windows needs two pieces of information: the share's current status and the canvas that renders it. Both come from the share action pointer `pShareAction`, and the Zoom plugin's `video-sdk/windows` skill checks that pointer for null before using it.

```cpp
if (!pShareAction) return;
ZoomVideoSDKShareStatus status = pShareAction->getShareStatus();
```

The canvas is then fetched with `pShareAction->getShareCanvas()`. The pointer arrives as the third parameter of the callback `onUserShareStatusChanged(IZoomVideoSDKShareHelper* pShareHelper, IZoomVideoSDKUser* pUser, IZoomVideoSDKShareAction* pShareAction)`.